The "Strategic Design" checklist in the mcp-builder skill's Node/TypeScript guide (anthropics/skills, for projects already on MCP SDK v1) has five items to confirm before finalizing a server. Tools enable complete workflows and are not just API endpoint wrappers. Tool names reflect natural task subdivisions. Response formats optimize for agent context efficiency. Human-readable identifiers are used where appropriate. Error messages guide agents toward correct usage.